**Q: A few of our products really need another photo. What does the merchant agent in Anthropic's commerce-agents repository do about that, given that it's working in text?**

It is instructed to write an image callout. In the catalog-listings skill, which covers the merchant agent's listing content work, a callout is a text description of the shot to add and what that shot should show. The skill pairs this with a caution: Claude is not to write the listing as though the photo already exists. The callout describes a picture still to be added, so the proposed title and description should not treat that picture as present.